**Activity Feed history and the fix for unverified domains**

The Compliance API Activity Feed kept its existing entries when, on November 13, 2026, it limited account activities (sign-outs, account deletions, and email-link or social-login sign-ins, among others) to members with email addresses on domains verified by the parent organization. Anything recorded before the change stayed in the feed. To have such activities recorded for members on other domains, the organization verified those domains. That step carried a warning: verifying a domain can affect SSO.